Before running third-party containers on a shared VM, the maintainer of an esports tournament site wants to know how much privilege they get and whether their logs will fill the disk.

The reference Docker Compose file for MCP tunnels on Claude Platform (research preview) pins the `cloudflared` and `mcp-proxy` images by SHA-256 digest and gives both services these settings:

```yaml
restart: unless-stopped
user: "65532:65532"
read_only: true
security_opt:
  - no-new-privileges:true
cap_drop:
  - ALL
stop_grace_period: 30s
logging:
  options:
    max-size: "10m"
    max-file: "3"
```

Each container runs as a non-root user on a read-only filesystem, with privilege escalation disabled and every Linux capability dropped. The `logging` options rotate logs using `max-size: "10m"` and `max-file: "3"`, and the stop grace period is 30 seconds. The file is one reference approach, and adapting it to an organization's security requirements is that organization's responsibility.